Audit and regulatory response depends on consistent, complete records and on structured access to conversations. For Claude Enterprise, those come from Smarsh Capture, which monitors and retains interactions over a direct connection to the Claude Compliance API. Before connecting it, the organization's Primary Owner enables the API, and an access key is created under Organization settings > API.